Open first, send second, then loop: that is the order for streaming an agent's response from a Claude Managed Agents (beta) session in Python. The user message goes out only once the stream is open, and each arriving event is handled according to its `event.type`.

```python
with client.beta.sessions.events.stream(session.id) as stream:
    client.beta.sessions.events.send(
        session.id,
        events=[{"type": "user.message", "content": [{"type": "text", "text": "Save the first 20 Fibonacci numbers to fibonacci.txt"}]}],
    )
    for event in stream:
        match event.type:
            case "agent.tool_use":
                print(event.name)
            case "session.status_idle":
                break
```

The opening call is `client.beta.sessions.events.stream(session.id)`.